**Can a smaller Claude organization use the Claude Tag API, and is it stable yet?**

*We aren't on Claude Enterprise, but I'd like to script our Claude Tag setup over HTTP. Is that possible, and is the API generally available?*

No on both counts. Only Claude Enterprise organizations have access to the Claude Tag API, so an organization on any other plan can't call it. The API is also still in beta rather than generally available. Enterprise organizations that use it identify the beta with this header value:

```
experimental-claude-tag-2026-10-21
```

Copy that string exactly, including the date at the end. The Enterprise restriction and beta status cover the endpoints for managing a Bundle's credentials, such as adding, listing, updating and deleting them.